**Choosing the default environment for Claude Code cloud sessions**

Cloud sessions that you launch from the Claude Code CLI have a default cloud environment, and you can decide which one that is. The selection is made with `/remote-env`. The command is distinct from the similarly named `/remote-control`, which makes the current session available for Remote Control from claude.ai.